A wedding planner working in Word adds last year's seating chart to her chat with Claude, notices that it is the wrong file, and never presses send. She assumes that the file stayed on her laptop.

With a Claude account sign-in, Claude for M365 uploads a file to Anthropic at the moment the user attaches it, before the message is sent, using that user's Claude sign-in. Her chart has therefore already been uploaded, unless code execution is off for her organization.

Each uploaded file expires 28 days after the add-in uploads it. If Anthropic does not accept an expiry for the user's organization, the add-in uploads the file with no expiry instead. The add-in does not delete files itself. Because attaching is the step that triggers the upload, the time to check that a file is the right one is before attaching it.